**Picking a token allowance without guessing**

A team building a pull-request fixing bot on the Claude API wants each job to have a spending target. Someone suggests using the average job size, and someone else proposes a round number.

The feature is task budgets, an advisory token allowance that the model sees and paces itself against. It is in beta, has a streaming requirement and is not available on every current Claude model. Sizing starts from measurement:

1. Run representative jobs without a budget and record token spend per task.
2. Take the 99th percentile of that spend as the starting budget.
3. Test up or down from there, one change at a time.

Measured on coding, pass rate fell a few points as the budget tightened, while cost per task fell by a much larger share. The price in pass rate grows as the budget tightens, so the team should track both numbers at every step.